Reviewing a Microsoft Word document often calls for tracked changes and for edits that are driven by comments. Claude supports both through an add-in that works within Word, and the same add-in can write a draft, redline a document, or carry out a review. Its name is Claude for Word, and it is part of Claude for M365, which also covers Excel, PowerPoint, and Outlook.